**How to mirror Claude Agent SDK (Python) sessions to S3**

A session store receives a copy of each transcript as the conversation runs. These steps set up `S3SessionStore`, the S3 reference adapter from the repository of the Claude Agent SDK for Python. It is reference code that you copy and own, not maintained production code.

1. Install the packages. `boto3` is not a dependency of `claude-agent-sdk`, so it has to be named explicitly.

```bash
pip install claude-agent-sdk boto3
```

2. Copy `s3_session_store.py` from `examples/session_stores/` into your project.

3. Grant four IAM actions on the bucket/prefix: `s3:PutObject`, `s3:GetObject`, `s3:ListBucket` and `s3:DeleteObject`.

4. Build the store and pass it as `session_store`. Messages are then mirrored to S3 automatically.

```python
import anyio
import boto3

from claude_agent_sdk import ClaudeAgentOptions, ResultMessage, query
from my_project.stores import S3SessionStore  # your copy

store = S3SessionStore(
    bucket="my-claude-sessions",
    prefix="transcripts",
    client=boto3.client("s3", region_name="us-east-1"),
)


async def main() -> None:
    async for message in query(
        prompt="Hello!",
        options=ClaudeAgentOptions(session_store=store),
    ):
        if isinstance(message, ResultMessage) and message.subtype == "success":
            print(message.result)


anyio.run(main)
```

5. To continue an earlier session, supply both the store and that session's ID.

```python
async for message in query(
    prompt="Continue where we left off",
    options=ClaudeAgentOptions(
        session_store=store,
        resume="previous-session-id",
    ),
):
    ...
```

In the bucket, a transcript appears as several JSONL part files:

```
s3://{bucket}/{prefix}{project_key}/{session_id}/part-{epochMs13}-{rand6}.jsonl
```

Every `append()` call adds one new part. A `load()` call lists the parts, sorts them and concatenates them into the transcript. Past 1000 part files in a session, `load()` still paginates correctly, but its latency grows linearly, which makes periodic compaction worth considering for long sessions.